**Opting in to event type change notices in MCP**

A client does not automatically hear when a Model Context Protocol (MCP) server changes its event types. Under SEP-3415, the Events extension (Final, created 2026-10-05), two conditions on the client's side must hold before `notifications/events/list_changed` arrives. The client needs a `subscriptions/listen` stream, because no other channel carries the notification, as with the core `list_changed` notifications. It must also have asked for it in that request's `notifications` filter, typed as `SubscriptionFilter`. The opt-in is the one field the extension adds to the filter, set to true:

```typescript
eventsListChanged?: boolean;
```